**Q: Where do the knobs for an agent run live in the Claude Agent SDK? I'm porting from Python to TypeScript and can't find `ClaudeAgentOptions`.**

In TypeScript the equivalent is called `Options`. Python uses `ClaudeAgentOptions`. Both hold the fields that control how the agent loop runs: how many turns it takes, how much it costs, how deeply Claude reasons, and whether tools require approval before running.

| Control | Python | TypeScript |
| :- | :- | :- |
| Turn limit | `max_turns` | `maxTurns` |
| Spending limit | `max_budget_usd` | `maxBudgetUsd` |
| Reasoning depth | `effort` | `effort` |
| Tool approval | `permission_mode` | `permissionMode` |

Keep in mind that not all models support the `effort` parameter.